**Who should run Claude for an AWS team?**

A team that builds on AWS and wants to keep its AWS account and billing can answer one question to pick its route to Claude. If AWS itself should operate the service, inside the AWS security boundary, the answer is Amazon Bedrock. If Anthropic should be the operator, with billing going through AWS Marketplace, the team wants Claude Platform on AWS.